A policy analyst sees that a Medicare coverage policy matched an imaging request and now needs the specific requirements inside it. Step 4 of the Intake & Assessment subskill in the Prior Authorization Review skill (anthropics/healthcare repository) does this, on the condition that a policy was found during the earlier validation step. Claude calls the CMS Coverage MCP Connector for the details of the LCD or NCD, the two kinds of Medicare coverage policy the skill uses:

```python
lcd_details = cms_lcd_details(
    lcd_id="[LCD_ID]",
    include_codes=True
)
```

From the result, Claude extracts four things: the coverage criteria that must be met, the covered indications (diagnoses), the documentation requirements, and the exclusions. It then displays "Policy details retrieved: [Policy ID] - [Title] with [N] coverage criteria".